Sofia ran three experiments back to back in a single Claude Code session, changing how hard the model worked each time, and ended with one combined number she could not split apart. She is a freelance data engineer who wants a separate figure per experiment.

To compare token use across effort levels, each level gets its own session, and each session closes with two commands. When Claude hands the work back, she checks consumption and notes the session's token total:

```text
/usage
```

Then she ends the session:

```text
/exit
```

Only after exiting does she launch a fresh session, in a new empty folder, at the next level, such as `claude --effort max`. The order matters because `/usage` reports just the current session, so the total has to be written down before she leaves. Other parts of that screen vary by plan.